The mobile team at a pharmacy-supplies wholesaler owns a Claude Console organization that sits under the company's Claude Enterprise account. Its lead wants activity recorded for the team's workloads and searches Console for a switch.

Her organization is a linked organization: a workload organization beneath the tenant's one parent organization, which centralizes identity, SSO and SCIM. The feature she needs is the Compliance API, and it is enabled at the parent level. From there it cascades to every linked organization, both claude.ai and Claude Console.

Her organization has not accepted the Enterprise Frontier Safeguards (EFS) terms, and a linked Console organization without EFS has nothing to turn on in Claude Console. She asks whoever manages the parent organization to enable the Compliance API, or contacts the company's account team.